The platform cutoff on Claude Models on Google Cloud (Anthropic managed) is a possible explanation when a long Resumable Messages (beta) request finishes after roughly 30 minutes with no resumption token. The default server timeout is 60 minutes, so the cutoff can arrive while the API has not yet reached the point where it would pause the turn. Shorten the timeout so the pause comes first, by sending the beta header and setting `server_timeout_minutes` anywhere from 15 to 29:

```json
{
  "server_timeout_minutes": 28
}
```